**Valid plugin paths in the claude-for-legal marketplace**

When a marketplace entry in `claude-for-legal` points to a vendored directory with a `source` such as `"./<dir>"`, that directory has to hold a plugin manifest at `.claude-plugin/plugin.json`. Whether the value is a path or a URL, it is also barred from including `..` or any shell metacharacter. Both requirements come from `claude-plugins-official`, which numbers its marketplace invariants I1–I11. The manifest requirement is I8, and the restriction on characters is I9.